**Try again, and other ways to resume an SSH task**

**Try again** is what you select in Claude Desktop when a task left running on a remote machine stopped before it finished; sending a message works as well. Start by opening the task's SSH session in Desktop. A stopped task may show a message like this:

```
Claude Code on <host> stopped when its sign-in ended
```

The exception is a session that shows `Claude can’t edit files`. For that one, start a new session.